The connect token and the setup token of a Claude Enterprise MCP (Model Context Protocol) tunnel do different jobs. With the connect token, `tunnel-client` opens outbound connections to Anthropic. With the setup token, the `setup` component adds its certificate authority (CA) to the tunnel. These two tokens are half of the tunnel credentials; the CA and the proxy's server certificate are the other half.